**Clicked Send request on the limit increase form, got an error. Claude Platform on AWS. Causes?**

Start with IAM. Submitting the **Request higher limits** form requires `aws-external-anthropic:CreateAccountRateLimitIncreaseRequest`, and the form returns an error at send time if your signed-in principal lacks it. Seeing the button depends on a separate action, `aws-external-anthropic:ListAccountRateLimitIncreaseRequests`, so an open form doesn't prove you can submit.

If both actions are granted, the error can come from the organization itself. HIPAA readiness, a Zero Data Retention (ZDR) arrangement, or customer-managed encryption keys (CMEK) each make the form unusable. An organization in that position gives the same details it would have typed into the form to its Anthropic account representative or to Anthropic support at support.claude.com.